**Q: If prompt capture is off, do user prompts vanish from Cowork's OTel stream completely?**

They still appear, just without their wording. Claude Cowork's OpenTelemetry (OTel) monitoring, available on Team and Enterprise plans, records each prompt that a user submits. When content capture includes user prompts, the event carries the prompt's full text. Otherwise, the prompt is recorded without its text, so you can see that a prompt was submitted but can't read it.

Content capture is controlled by the `otlpContentCapture` device policy and is off by default in current versions of Claude Desktop. Some older versions can send prompt text when the policy isn't set, until they update.